# How to Prepare an npm Package for the MCP Registry

These steps set up an MCP (Model Context Protocol) server distributed through npm so that the MCP Registry can verify its ownership. The Registry is still in preview: data resets or breaking changes are possible before general availability, and problems go to https://github.com/modelcontextprotocol/registry/issues.

**1. Use the npm public registry.** For npm packages, `https://registry.npmjs.org` is currently the only registry that the MCP Registry supports.

**2. Write `server.json`.** Fill in the top-level `$schema`, `name`, `title`, `description` and `version`. Then add an entry to `packages` with `registryType` set to `"npm"`, along with `identifier`, `version` and `transport`.

```json
{
  "$schema": "https://static.modelcontextprotocol.io/schemas/2025-12-11/server.schema.json",
  "name": "io.github.username/email-integration-mcp",
  "title": "Email Integration",
  "description": "Send emails and manage email accounts",
  "version": "1.0.0",
  "packages": [
    {
      "registryType": "npm",
      "identifier": "@username/email-integration-mcp",
      "version": "1.0.0",
      "transport": {
        "type": "stdio"
      }
    }
  ]
}
```

The `identifier` is the npm package name, `@username/email-integration-mcp`. It is a different string from the server `name`, `io.github.username/email-integration-mcp`.

**3. Add `mcpName` to `package.json`.** The Registry verifies ownership of an npm package by checking this property, which MUST match the server name from `server.json`.

```json
{
  "name": "@username/email-integration-mcp",
  "version": "1.0.0",
  "mcpName": "io.github.username/email-integration-mcp"
}
```

**4. Compare the two files.** The `name` in `package.json` lines up with `identifier` in the package entry, and `mcpName` lines up with the top-level `name` in `server.json`.